An organization that wants to see how much its developers use Claude Code, what that use costs, and what tool activity takes place can have Claude Code export that data. Claude Code produces time series metrics through the standard metrics protocol, events through the logs/events protocol, and, if wanted, distributed traces. The mechanism behind all three is OpenTelemetry, often shortened to OTel.